**Which slash commands come with Claude's PayPal plugin?**

The PayPal plugin in the Claude plugin marketplace includes five slash commands:

```
/doctor
/explain-error
/sandbox
/setup
/test-accounts
```

Two of them deal with problems: `/doctor` diagnoses PayPal integration issues, and `/explain-error` explains a PayPal API error code or message. The `/setup` command configures the plugin itself. The remaining pair concerns the PayPal sandbox, with `/sandbox` showing setup, credentials and developer dashboard resources, and `/test-accounts` showing test accounts and scenario-specific testing tips.